`kind.type` classifies a Safety Notice in the beta Safety Cases API, part of Anthropic's Compliance API. A Safety Notice is Anthropic's message about one or more of your Safety Cases, or about your whole organization, and it can set a time by which to answer. `response_requested` asks for a response, which you give by responding to the Safety Case. `warning` marks a warning. `question` is answered by contacting your Anthropic account team. Other kinds can be added, so accept unknown ones.